A property-management software vendor gives each customer its own server address. Its engineer, Ama, submitted the company's remote MCP server for listing to Claude users and planned to go live straight after approval, but this kind of setup has an extra gate.

In the Connectors Directory developer portal at claude.ai/directory/manage, the Connection step offers **Users connect to different URLs**, with two choices: **Multiple URLs** and **URL pattern**. That setting fits a product like hers. A listing using either choice can be published only once it has the **Verified** label. The Community approval that Anthropic gives by default after its automatic policy scan isn't enough, so Ama's launch plan has to wait for Verified status. If the listing goes to Verified review, a reviewer asks for test access by email, and credentials shouldn't be entered in the portal.